Positive framing is a prompting technique for current Claude models, including Claude 4.6 and later models and Claude Haiku 4.5. It describes the format you want rather than the format to avoid, and it is one of the particularly effective ways to steer output formatting. A typical swap looks like this:

```text
Instead of: Do not use markdown in your response
Try: Your response should be composed of smoothly flowing prose paragraphs.
```